**Worked example: a grade 4 lesson on Westward Expansion**

Suppose a teacher asks Anthropic's `k12-lesson-plan-creation` skill (repository anthropics/k12-teacher-skills) for a fourth-grade lesson in a unit on "Was Westward Expansion good for America?", one of the skill's sample compelling questions, which anchor a unit. Fourth grade falls in the 3–5 band, and that settles several choices.

Background knowledge can arrive as a short informational text at Lexile 600–850 or as a teacher-led mini-lecture. Students interact with 5–6 vocabulary words before they read the sources. The sources are accessible primary sources with some scaffolding, such as sentence-level glosses on hard vocabulary, and the skill notes that photographs and short documents work well at this level.

Students answer the analysis questions in writing. Claude registers two or three of them in the `shared` object of `lesson.json`, under `shared.q1` to `shared.q3`, each in this form:

```
{student: <question>}
```

A draft such as "Who wrote this source?" breaks the skill's rule, because a student with two sources in hand cannot tell which is meant. "Who wrote Source A?" meets it. Every question names "Source A", "Source B" or "both sources".

The lesson closes with an exit ticket of one paragraph in the claim-evidence-reasoning structure. Had the class been in K–2, the ticket would have been a drawing plus 1–2 dictated or written sentences, or a class discussion with responses recorded by the teacher.

At Step 5 (Output), the framing entries go into `shared` as well. `shared.subject` is `"Social Studies"`, `shared.standard_code` and `shared.standard_text` hold the standard verbatim, and `shared.supporting_question` holds the lesson's narrower question as one student-facing sentence. The entries `shared.vocabulary`, `shared.misconceptions` and `shared.look_fors` follow the `references/lesson-json.md` schema.